`session_thread_id` names one specific thread in Claude Managed Agents (beta), which makes it the right key when a workflow run, the execution of an agent-written program, has many agents working. Java spells it `sessionThreadId`, PHP `sessionThreadID`, and C# and Go `SessionThreadID`. The `agent_name` field can't serve this purpose, because threads of one run can share the same name.